**Q: I included `rawdata_renderer_interface.h` from the Zoom Windows SDK, and it mentions `YUVRawDataI420`. So why does the compiler say the type is undefined?**

That header names the class without defining it. `rawdata/rawdata_renderer_interface.h` contains only a forward declaration:

```cpp
class YUVRawDataI420;  // Forward declaration only!
```

The full class definition is in a different file, `zoom_sdk_raw_data_def.h`. The Windows build-errors guide in the Zoom plugin for Claude (anthropics/knowledge-work-plugins) identifies this as the root cause of two messages: "use of undefined type 'YUVRawDataI420'" and "incomplete type is not allowed". Its solution is to include `zoom_sdk_raw_data_def.h` in your renderer delegate header so that the complete definition is available.